**Will installing dozens of Agent Skills eat up Claude's context window?**

You can install many Skills without a context penalty. The only part of a Skill that is always loaded is Level 1, its metadata: the `name` and `description` fields in the Skill's YAML frontmatter. Claude loads this metadata at startup and includes it in the system prompt.

Until a Skill is triggered, its name and description are all that occupy context, at roughly 100 tokens per Skill. The longer instructions in the body of `SKILL.md` enter the context window only after a request matches the Skill's description and Claude reads the file.